**Command to start a new web-artifacts-builder project?**

Run the initialization script with a project name, then change into the directory of that name:

```bash
bash scripts/init-artifact.sh <project-name>
cd <project-name>
```

Replace `<project-name>` with the same name in both lines. This is the first step of the web-artifacts-builder skill in Anthropic's anthropics/skills repository, a suite of tools for building elaborate claude.ai HTML artifacts. The script creates a new, fully configured React project. From there, the artifact is developed by editing the generated files, and it is later bundled into a single HTML file with `scripts/bundle-artifact.sh`.